The Claude Code exclusions in Anthropic's Compliance API number three. Usage is not included when it is authenticated with a Claude Console Developer API key, when it runs through any cloud platform, or when it takes place in a Claude Code cloud session. A cloud session is one that runs on cloud infrastructure instead of the user's machine. The third exclusion has an exception: the remote session endpoints return a cloud session when it belongs to a project in the new projects experience, and only then.